**What is Subbly? I spotted it among the Claude plugins.**

Subbly is a plugin listed in the Claude marketplace, and its listing calls it "The all-in-one ecommerce platform." The listing describes Subbly as a platform that lets you use AI to launch, run and grow a business, and it names two kinds of business model: any ecommerce model and any subscription ecommerce model. That description is Subbly's own claim as it appears on the marketplace page, so read it as the vendor's summary of what it offers. The page carries an "Add to Claude" option and a list of the tools the plugin exposes, among them tools for subscriptions, orders, bundles and customer balances.